A chief of staff at a growth equity firm has found a recorded session on AI and is deciding whom to send it to. The deal partners seem obvious, but she is unsure about the junior analysts, the people who work with portfolio companies, and the colleague who writes to investors. Some have never opened Claude, while one group uses it daily.

All of them fall within the stated audience of Anthropic's on-demand webinar "Claude for Investing Teams". It is intended for deal teams, analysts, portfolio operations and IR (investor relations) professionals at private-markets firms. Experience level does not narrow the list: the session is meant both for people just getting started with Claude and for those looking to scale it across their team.

Anthropic says that viewers will "leave with a concrete picture of what works and where to begin." She can forward the link to all four groups.